A conversation designer is setting the personality for a health chatbot. A warm assistant gets people to open up, but she worries that one that always agrees could keep users coming back while doing them no good.

Juno, an AI health assistant for chronic illness that runs on Claude, treats tone as a deliberate choice. It stays non-judgmental so that people tell it things they might hold back in a live conversation, which surfaces patterns a clinical intake might miss. The Claude customer case study on Juno also names the risk: a model that agrees with whatever a user says can be highly retentive and quietly harmful. Juno's CEO, Marshall Gould, set the goal apart from pleasantness. "Our aim isn't to be the nicest chatbot in the world," he said. "It's to create something more actionable, to make people healthier."